The plugin-dev command-development skill lists three locations for Claude Code slash command files. Project commands go in `.claude/commands/` and are shared with the team. Personal commands go in `~/.claude/commands/` and are the user's own. Plugin commands go in `plugin-name/commands/`, where `plugin-name` stands for the plugin's directory, and are specific to that plugin.